When a lesson covers several kinds of literacy task, the primary scaffold should serve whichever task below-level students most need help with. Grade level does not drive the selection; the literacy task does. The choice also comes first in sequence, ahead of the density cap that holds embedded scaffolds to 1–2 per task. Claude is given this procedure in the ELA (English language arts) reference of the `k12-lesson-differentiation` skill in Anthropic's k12-teacher-skills repository.